Ten minutes after the admin redeployed the gateway with team-level cost logging, backend developer Wei notices his requests are still logged without a team. He has been signed in to Claude Code since the morning.

His sign-in predates the change. Once an admin sets `billing_group_tag`, the key in the `admin:` block of `gateway.yaml` used to log spend by group on a Claude apps gateway, each developer has to pick the change up. There are two ways:

- Run `/login` in Claude Code to sign in again.
- Wait up to `session.ttl_hours` for the existing sign-in to renew.

Wei runs `/login` and avoids the wait. For his group to be logged, he also needs the `attributionProject` setting naming it, and both his machine and every gateway replica must run Claude Code v2.1.327 or later.